**What do I have to double-check in a `/fto-triage` memo before relying on it, and where do mistakes tend to turn up?**

Check every patent number, claim quote, date and prosecution fact. The Citation verification section of the `fto-triage` memo, from the ip-legal plugin in Anthropic's claude-for-legal repository, requires each one to be verified against the authoritative record before reliance: USPTO PatentCenter / PAIR, the EPO register or a national equivalent. The template singles out claim quotes as the most common error site, because a single word changes the analysis. It closes with one more rule: "Do not cite a result you cannot open."